A platform engineer at a logistics company tries to pick the provider and model for everyone's Claude Desktop sessions by adding environment variables to the company's Claude Code policy file. The variables sit under the `env` key of managed settings, the organization-level settings that override project and user settings.

That route is closed. In Claude Desktop's local, SSH, WSL and Cowork sessions, `env` in managed settings can't choose a provider, can't choose the session's model, and can't set `CLAUDE_CODE_DISABLE_FEATURE_FLAGS`.

For the model, the engineer has a dedicated managed key on Team or Enterprise plans: `model` sets a starting model ID for new local sessions. The model picker marks that model **Set by admin**, and users can still pick another model for a session. To limit the choice, a model restriction such as `availableModels` fits, and Desktop enforces it the same way as the terminal CLI.